Replaying captured conversations to see where Claude `thinking` blocks get lost costs money, because the replays and test requests go to the Messages API as real calls at the model's normal rates. Nothing is sent until the cost has been stated and you have approved it. Output is limited to a few tokens per replay, and `tool_choice` is `none` so that no tools execute. These are the terms under which `/claude-api preserved-thinking-migration`, from Claude Code's `claude-api` skill, makes its requests.